A tennis club's afternoon court requests sometimes land in the middle of the night. Omar, who built the club's MCP server so that Claude can reserve courts, declared the input as `hour: int` and assumed that settled it. His first fix was the description "The hour."

An input is a value Claude gives a tool on each call, and its type says only what kind of value it takes. `hour: int` means a whole number; it doesn't say whether hours run from 1 to 12 or from 0 to 23, so for 2 p.m. Claude could send 2 or 14. "The hour." merely repeats the input's name and leaves the same doubt. Omar should write "Start hour on a 24-hour clock (2 p.m. is 14)." A 24-hour clock runs from 0 to 23 and the example fixes 2 p.m. at 14, so Claude has only one choice.